Sellers on a handmade-sticker shop upload artwork, and the developer wants Claude to run code that checks pixel dimensions and makes thumbnails. She is writing the file picker's list of accepted formats and needs to know which ones can be passed along unchanged.

The Claude API's code execution tool supports four image formats for upload: JPEG, PNG, GIF and WebP. A file picker limited to those four matches the supported list; for artwork in any other image format, the app can convert it to one of them first. The tool gives Claude a sandboxed container with Python 3.11, where the image library pillow is pre-installed for the measuring and resizing. It is enabled with one entry in the request's `tools` array:

```json
{
  "type": "code_execution_20260120",
  "name": "code_execution"
}
```